# Design note: why a tunnel CA is identified before it is revoked

**Scope:** MCP tunnels in Claude Enterprise, where each install of the tunnel stack (the tunnel client and proxy that you deploy) uses a certificate authority, or CA.

## The constraint

Revocation has no grace period. The moment a CA is revoked, every install that still depends on it begins failing requests. Two actions end the outage: an Owner adds that CA again, or you replace the CA on the affected install. Until one of them happens, the failures continue.

## Who does what

The work is split between two roles. The person who operates the installs can read their certificates. The person asked to revoke a CA is an Owner or Primary Owner. The operator therefore collects the evidence first, by printing the CA fingerprint on each install, and only then makes the request.

## How an install is tied to a CA

The tunnel's page lists CAs under **Certificates**. A printed fingerprint is 64 hexadecimal characters long, and the entry it matches is the CA belonging to that install. If any install's fingerprint matches the CA proposed for revocation, that install would break immediately.

Releases before 3.0.0 follow a different path: the fingerprint comes from your Anthropic account team, and no certificate is revoked until you have it.

## An assumption to avoid

When an install serves your own server certificate, recency says nothing about which CA it uses. The fingerprint must come from the `ca.crt` of the CA that signed the `tls.crt` deployed on that install, and that might not be your newest CA. Fingerprinting the newest one by habit can make an older CA look unused while an install still relies on it.